Custom skills for Claude, which teach it a repeatable procedure for a specialized task, can be created by anyone. The author writes the instructions in Markdown, and simple skills require no coding at all. When more advanced functionality is needed, executable scripts can be attached to a custom skill alongside those written instructions.